`client.Messages.Batches.ResultsStreaming` retrieves the results of a Claude Message Batches API batch in the Anthropic Go SDK. It takes the batch ID and an `anthropic.MessageBatchResultsParams{}` value, and returns a stream. The caller defers `Close()`, advances with `Next()`, reads each item with `Current()`, and checks `Err()` once the loop is over.

```go
stream := client.Messages.Batches.ResultsStreaming(ctx, batch.ID, anthropic.MessageBatchResultsParams{})
defer stream.Close()
for stream.Next() {
    result := stream.Current()
    fmt.Println(result.CustomID)
}
if err := stream.Err(); err != nil {
    log.Fatal(err)
}
```